A developer used to relational databases wonders how projects, tickets, comments and users could all be stored in one table. The Canopy build plan gives a worked layout. It lives at `prompts/canopy/BUILD_PLAN.md` in Anthropic's archived repository anthropics/riv2025-long-horizon-coding-agent-demo and specifies a JIRA-like app on DynamoDB with a single-table design.

Items are addressed by composite keys, made of a partition key (PK) and a sort key (SK). Prefixes on the values show what kind of thing each key refers to:

```
PK: PROJ#{projectId} | ISSUE#{issueId} | SPRINT#{sprintId} | USER#{userId}
SK: METADATA | ISSUE#{issueId} | COMMENT#{commentId} | ACTIVITY#{timestamp}
```

The partition key therefore identifies a project, issue, sprint or user. The sort key is either the fixed value `METADATA` or a value naming an issue, a comment or a timestamped activity.